**Q: Can someone show a full compaction config with a custom summary prompt? Python please.**

Compaction on the Claude API is an entry of type `compact_20260112` in the `edits` array of `context_management`. This example is for a research agent comparing model organisms in aging studies:

```python
context_management={
    "edits": [{
        "type": "compact_20260112",
        "trigger": {"type": "input_tokens", "value": 150_000},
        "instructions": (
            "Summarize this research agent transcript. Preserve every "
            "quantitative lifespan figure and effect size with its "
            "source organism, and note which documents have been read "
            "and which remain. Wrap the summary in <summary></summary>."
        ),
    }]
}
```

The `trigger` makes compaction fire when context crosses 150,000 input tokens, at which point the older conversation is replaced by a summary. The `instructions` string fully replaces the default summarization prompt, which is why it states the task, lists the details to preserve and asks for the `<summary></summary>` wrapper itself.